**How is a call billed when two models worked on it, and where do I see that?**

*Server-side fallback, Claude API.*

Billing is defined attempt by attempt. An attempt is one model's run at your request: the requested model first, then each fallback model that runs after a safety-classifier refusal. The response reports the billing for those attempts, so read it there and don't assume that the model you requested accounts for the whole call.

Some per-attempt behavior affects your estimates. Each attempt's `max_tokens` caps only its own output, so a stream's total can exceed it. Prompt caches belong to one model, and the fallback model doesn't read the first model's cache. Token counting doesn't accept `fallbacks`, so count with each model's ID. The feature is in beta (`server-side-fallback-2026-07-01`) on supported models such as `claude-fable-5-2`.